**Upgrade notes: moving a Claude API invoicing assistant from Claude Sonnet 5 to Claude Sonnet 5.6**

One capability that differs between these models is the mid-conversation system message, a `role: "system"` entry placed inside `messages[]` after the history so that the cached prompt prefix is left alone.

**Before the upgrade.** Claude Sonnet 5 does not offer this message type. An application on that model delivers operator instructions through top-level `system`.

**After the upgrade.** Claude Sonnet 5.6 accepts it without a beta header, provided the platform supports it. The supporting models by family are:

| Family | Versions |
|---|---|
| Claude Opus | 4.8, 5, 5.5, 5.6 |
| Claude Fable | 5, 5.1, 5.2 |
| Claude Mythos | 5, 5.1, 5.2 |
| Claude Sonnet | 5.5, 5.6 |
| Claude Haiku | 5.5 |

**Gate the new path.** Choose the delivery method by checking the model ID and the platform ahead of the call; trying the message and catching an error is the wrong test. Where support is missing, the instruction can travel in a `<system-reminder>` block, which is operator text inside a user turn. Unlike `role: "system"`, such text can be forged by anything that writes to user-visible input.

**Keep one case out of the new path.** The assistant has a quick-total feature that asks questions like "What is the sum of these line items? Number only." Suppose the application wants to add a note about rounding. On Claude Sonnet 5.6, a system message positioned right after a question that requests only a calculation's result can lead the model to skip thinking and return a wrong answer. The rounding note therefore goes in the user message, ahead of the question.